**Q: I got my list of roles for a connector back, but it's all `rbac_role_...` IDs. Where are the human-readable names? Did I miss a parameter?**

You didn't miss anything. Entries from the List Connector RBAC Roles endpoint, `GET /v1/organizations/connectors/{connector_id}/rbac_roles` in the beta Connectors API for Claude Enterprise organizations, identify each role by `rbac_role_id` alone, and the name is not part of the entry. The name lives in the role's `display_name`, which you read with the Get RBAC Role endpoint. That endpoint needs its own scopes, so confirm your key satisfies them rather than assuming the scope that let you list the connector's roles carries over.